**Checking whether setup applies to your tunnel at all**

Not every Claude Enterprise MCP tunnel install runs setup. The deciding factor is the certificate option chosen for the tunnel, so look at that before attempting a rerun. One option leaves setup out, and it is the one that `kubectl apply` demands. An operator who deploys that way, or who picked the option on another tool, is using the option called your own server certificate.